**Briefing: what the Zocks connector does and does not give the `/pre-meeting` skill**

Zocks is the example meeting-intelligence tool in the `/pre-meeting` skill of the Claude for Financial Advisors plugin. Several of the skill's rules follow from limits it describes in the Zocks MCP, the set of tools Claude uses to read Zocks data.

**No finished brief.** The skill reports that there is no Zocks "prep" endpoint. Claude can read contacts, meetings, per-meeting AI results and insights as separate pieces, but not the brief that Zocks's product UI generates. Claude assembles the picture from those pieces. It also authors the prep doc's Proposed Agenda from the data it gathered, and never passes off a Zocks-generated agenda or prep, or Zocks's Default Prompts, as a replacement.

**No household record.** In Zocks, the skill says, a household is simply "the people who usually meet together." The CRM's household record is therefore the book of record. Meeting extractions add color and are reconciled against it, and one meeting's extraction is not authoritative.

**No view into integrated systems.** The MCP tools return Zocks's own meeting data, not data from the systems Zocks connects to. Anything drawn from the tool is cited by meeting date, with the meeting ID where one is returned, and a fact the Zocks MCP didn't return is never attributed to a CRM or planning system.

**Insights at two scopes.** Where the connector has an insights tool, firm-wide trending topics, sentiment and referral opportunities go to Talking Points rather than Since We Last Met. A result tied to the specific client is routed to Relationship Signals.